An analyst named Gabriel receives `data.csv` from tools that leave Windows line endings, and he fixes it by hand after each rewrite. Claude Code can run the cleanup through a FileChanged hook, which fires whenever a watched file changes on disk, whether a `Bash` command or an outside script changed it.

He names the file in the matcher and points a command hook at a script:

```json
{
  "hooks": {
    "FileChanged": [
      {
        "matcher": "data.csv",
        "hooks": [
          {
            "type": "command",
            "command": "/path/to/normalize-line-endings.sh"
          }
        ]
      }
    ]
  }
}
```

The script must be executable. It takes the changed file's absolute path from the `file_path` field of the JSON on stdin:

```bash
#!/bin/bash
FILE=$(jq -r .file_path)
if grep -q $'\r$' "$FILE"; then
  perl -pi -e 's/\r$//' "$FILE"
fi
```

To test it, Gabriel asks Claude to append a CRLF line with `Bash`; the file should end up with LF endings.